**Q: Zoom Video SDK, Windows: which callback and object for video, and which for screen share?**

They differ on both counts. For video, the key object is the user, `IZoomVideoSDKUser*`. You access the video with `user->GetVideoCanvas()` and subscribe in the `onUserVideoStatusChanged` callback.

Screen share goes through a different object, `IZoomVideoSDKShareAction*`, which represents one specific share stream. You obtain it from the callback and subscribe in `onUserShareStatusChanged`.

This comparison comes from the Windows screen share guide in the Zoom plugin, a partner-built Claude plugin in Anthropic's knowledge-work-plugins repository. The guide's critical difference between the two is that a user has a single video stream but may have multiple active share actions at once.